Key handling, meaning creation, copying and rotation, drops out of a Claude API setup when the code receives a short-lived access token for a single workspace in place of a Developer API key. Three methods work this way. On your own computer it is CLI sign-in; in CI or on a server or cluster with an identity provider it is Workload Identity Federation; in an iOS or macOS app it is App Attest.